`palmate`, written in lowercase, is a skill included in the Palmate plugin for Claude. Its description says when it applies: "Use whenever the user mentions Palmate or their chatbot, live support or WhatsApp business messaging". The description goes on to name tasks that fall under it, among them reading or analysing bot conversations, statistics and reports, along with WhatsApp templates and contact lists.